Connect tokens and setup tokens are the two token kinds used by a Claude Enterprise MCP tunnel. A connect token authenticates the tunnel client's outbound TLS connection. A setup token should be revoked after setup, and revocation steps exist for both Helm and Docker Compose installs. Holding the two together lets an attacker add their own certificate authority (CA), run a proxy that Anthropic trusts, and read your requests.